**Arguments of `anthropic_beta_external_storages`**

The `anthropic_beta_external_storages` data source, part of the Anthropic Terraform provider (public beta), accepts three arguments, and all of them are optional: `betas` (List of String), `max_items` (Number) and `user_profile_ids` (List of String). Its schema defines no required argument, so a block with an empty body is complete.

```hcl
data "anthropic_beta_external_storages" "example" {}
```